Forced tool use, meaning a `tool_choice` of type `any` or type `tool`, returned a 400 error on Claude Sonnet 5.5 (`claude-sonnet-5-5`) from its launch on September 28, 2026. Anthropic counted this among five ways that code written for Claude Sonnet 5 could break on the newer model. Both types drew the error, so swapping one for the other was not a fix.